# Troubleshooting: long conversations after a switch to Claude Opus 5.6

Use these checks when a Messages API application moves running or long-lived conversations to Claude Opus 5.6 and needs to find what it missed.

**Did the system prompt or tool list change mid-conversation?** Several migration steps alter `system` or `tools`. Roll those edits out in new conversations. Applying one to a conversation already in progress might require you to drop the blocks that fail. The Ruby SDK names the first field `system_`, and the C# and Go SDKs use `System` and `Tools`.

**Does the code rewrite past turns or strip thinking?** Leave earlier turns exactly as they were, and return every thinking block with the next request. This applies if you came from Claude Opus 5.5, 5, 4.8, 4.7, 4.6, 4.5, 4.1, Claude Sonnet 5.5, or Sonnet 5.

**Was history trimmed at the moment of the switch?** When a conversation changes models, continue to send its full history. No starting model is exempt from this step.

**Can a conversation hop between accounts?** An application that spreads traffic over several accounts has to keep each conversation in its original account or in a linked one. Check the routing if you came from Claude Opus 5.5, 5, 4.8, 4.7, 4.6, 4.5, 4.1, or Claude Sonnet 5.

**Is compaction on?** Compaction produces summaries of the conversation, and on Claude Opus 5.6 you should leave room for long ones. This check holds for every starting model, including Claude Sonnet 5.6.